Amazon Bedrock identifies Claude Fable 5.1 with a prefixed model ID, and there are two versions of it. The entry for Amazon Bedrock is:

```
anthropic.claude-fable-5-1
```

The entry for Amazon Bedrock (bedrock-runtime) adds `global.` at the front:

```
global.anthropic.claude-fable-5-1
```

Both strings end in `claude-fable-5-1`, which is the ID that Claude Fable 5.1 uses with no prefix on the Claude API. Among the platforms that offer the model, only these two Bedrock options put anything before that name.